**Telling an auth failure from an unreachable MCP server in a script**

A missing sign-in and a server that is down call for different responses, and a shell script can separate them without parsing prose. It needs two things: stderr saved to a file, so the JSON error is available for unexpected cases, and a `case` on `$?`. With the MCP Inspector CLI, code `3` signals authentication and code `4` signals an unreachable server. Set `URL` to the HTTP endpoint first.

```bash
if out=$(mcp-inspector --cli "$URL" --transport http --method tools/list 2>err.json); then
  echo "$out"
else
  case $? in
    3) echo "needs auth: run the web inspector once to sign in" ;;
    4) echo "server unreachable" ;;
    *) jq .error < err.json ;;
  esac
fi
```